**Our billing code scares me, but our test fixtures change constantly. Can Claude help us review those differently?**

That is the use case for Claude Approvals, a check on GitHub pull requests that follows a policy file in your repository. The policy sets how many people have to approve a change to a path, so you can ask for more approvers on risky changes and fewer on routine ones.

For your two cases, you could require two people for billing code and one person for test fixtures once Code Review passes. Code Review is the Claude Ship agent that can review pull requests automatically. Approvals is also part of Claude Ship and is in public beta for Claude organizations on Team and Enterprise plans.